**Q: IT told me we use an "LLM gateway" for Claude in Word. What do I actually type in, and how will I know it worked?**

An LLM gateway is a proxy that forwards your requests to the model provider your organization chose. In the Claude add-in for Microsoft 365, select "Cloud provider or gateway" on the sign-in screen and choose Gateway. Two values are needed: the gateway URL, which is the HTTPS base URL of the proxy (for example `https://llm-gateway.example.com`), and the API token that your IT team provided. Enter only a gateway-issued token there, not a raw cloud-provider credential. The add-in then checks the connection by sending a test request to the gateway. When that request succeeds, you see the main add-in experience.